The List Connector RBAC Roles endpoint of the Claude Connectors API (beta, Claude Enterprise organizations only) gives back one entry for each RBAC Role in the organization. A role appears whether or not it grants the Connector. Entries follow the order in which the List RBAC Roles endpoint returns the roles, and the list is empty for an organization that has no RBAC Roles.